An existing Anthropic commitment or pay as you go can each cover Claude usage that a customer runs inside a partner's product, although some promotional credits can't be applied to it. The charges land on the customer's Claude Platform organization and follow its existing billing terms. This is how payment works under linked billing, the beta option offered by some partner products on Claude Marketplace.